Among the tasks that `/ip-legal:fto-triage` leaves to others are drafting patent claims and assessing damages exposure. The skill, which performs freedom-to-operate triage in Anthropic's claude-for-legal ip-legal plugin, says of claim drafting that "This plugin does not go there" and routes such work to prosecution counsel. On damages, its position is that damages modeling is an expert's job, so the triage memo contains no assessment of exposure.